**Which batch calls accept `betas:`?**

*Terse one. Claude PHP SDK, Message Batches, beta features. Is `betas:` only for creation, or also when I read results? And which client path?*

Use `$client->beta->messages->batches`, the beta namespace for message batches in the Claude PHP SDK. It takes `betas:` in both places: on `create()` when you submit the batch, and on `resultsStream()` when you read the results. The names are the same as in the non-beta `$client->messages->batches`, so there is nothing new to memorize, and `resultsStream()` remains the results method.

```php
$batch = $client->beta->messages->batches->create(requests: $requests, betas: $betas);

// poll retrieve($batch->id) until processingStatus === 'ended'

foreach ($client->beta->messages->batches->resultsStream($batch->id, betas: $betas) as $entry) {
    echo $entry->customID, ': ', $entry->result->type, "\n";
}
```

Here `$betas` holds the betas that you want to pass.